Right after adding `anthropic-java` to a bike-share support bot, a developer noticed Jackson 2.19.4 in the dependency tree. The company's other services run on Jackson 2.15, and he wonders whether aligning this project with them would break the Claude calls.

The Anthropic Java SDK uses Jackson, a Java JSON library, for serialization and deserialization. It depends on version 2.19.4 by default but is compatible with version 2.13.4 or higher, so 2.15 falls within the supported range and the default may be overridden in the Maven or Gradle config.

Going below 2.13.4 is a different matter. The SDK throws an exception at runtime if it detects an incompatible Jackson version, for example when an override in the build config replaced the default. Older Jackson versions also have bugs that can affect the SDK, and upgrading Jackson is the expected fix for those.